# Design Note: Layered Privacy Safeguards in Clio

**Scope.** Clio is the Anthropic system that finds trends in how Anthropic's AI products are used. This note covers Clio as run for research or for aggregate analysis of product usage. It does not cover the different, safety-focused version, whose results can be linked back to individual accounts.

**Anonymize and generalize.** Clio automatically anonymizes information and aggregates it. What it extracts is limited to general patterns and trends, with private or sensitive details left out.

**Set a floor on aggregation.** Clio does not depend on a single protection. It applies multiple privacy safeguards, and one of them is minimum aggregation thresholds. These thresholds require each insight to represent a meaningful diversity of users and inputs, which guards against anyone identifying an individual's specific usage patterns.

**Verify automatically.** Automated verification is another of the safeguards. Together with the thresholds, it serves to ensure that results reveal nothing about individuals. The protection extends to small groups of customers as well.

**Validate the system.** Anthropic has put Clio through extensive testing, auditing and benchmarking. The goal of that work was to validate that outputs produced for research or aggregate usage analysis contain no identifiable private information.

**Account for outside readers.** The audience for Clio's insights is not always internal. To further advance its mission, Anthropic may share aggregate, privacy-preserving insights about how its AI systems are being used with external audiences or with the public. The diversity requirement in the aggregation thresholds applies to each insight, guarding against the identification of any one person's usage.